**The risk detection page gives me a one-line message and nothing else. Is the console hiding the details somewhere? This is self-hosted Claude Managed Agents.**

Usually the details aren't in the console at all. For many risk detection messages, the page shows only a short status, and the reason is in the server log. Search that log first, before you restart the server.

For a Docker Compose deployment:

```
docker compose logs migrate cma-server
```

For Kubernetes:

```
kubectl -n cma-server logs -l anthropic.com/role=server --tail=-1 --prefix
```

As an example, "Last check couldn't start" means that the server's setup stopped the check, and the log names the reason. Likewise, the page only counts the sessions that weren't reviewed, while the log lines name them.